**Briefing: two scheduled agents in claude-quickstarts**

*Subject.* Two projects in Anthropic's claude-quickstarts repository show Claude Managed Agents running on a cron schedule: Managed Agents: Daily Brief and Managed Agents: Sentry.

*Daily Brief.* Every weekday this agent goes through your Slack channels and GitHub pull requests, then posts a single short brief to Slack. The whole deployment exists as files, which are applied with `ant apply`. Those files define six resources: the agent, its environment, two memory stores, a vault and the cron deployment. One memory store holds preferences and is read-only; the other holds state and is read-write.

*Running unattended.* Daily Brief's run steps are designed to fail well when nobody is watching. It keeps a bookmark for each source it reads and a ledger that guards against repeats. If one of its sources could not be read, the agent reports it as unreadable rather than as a quiet day.

*Sentry.* This quickstart is a scheduled Sentry triage agent. Its deployment starts a session on a cron schedule with no host process. Guided setup comes from Sentry's Agent Plugin, and a refreshable MCP OAuth credential is persisted in a vault for issue triage and Seer root-cause analysis.

*Getting either one running.* Each quickstart has its own README and setup instructions. The general sequence for the repository is to clone it, move into the quickstart's directory, install the required dependencies, set your Claude API key as an environment variable, and run the application.